An associate who edits workbooks before they circulate keeps receiving files where she cannot tell thousands from millions and where long blocks of rows cannot be folded away. She wants a short layout standard to check against.

Task 2 (Financial Modeling) of the initiating-coverage skill in Anthropic's anthropics/financial-services repository sets one for the Excel models Claude builds. It calls for professional borders and shading, clear section headers, and grouped rows so that detail can be collapsed. Key inputs and outputs get named ranges. Units must be clear, for example $ thousands or $ millions. Formulas contain no hardcoded numbers, with an exception for constants such as 12 months.

Applying the last rule, she would accept a formula that divides an annual figure by 12. She would reject one with a margin typed directly into it, since that number is not a constant.